**Two Analyses Compared: Performance and Allocation in client-review**

The client-review skill, found in the meeting-prep-agent plugin of Anthropic's anthropics/financial-services repository, runs six steps: Client Context, Portfolio Performance, Allocation Review, Talking Points, Proactive Recommendations and Output. The second and third steps are the analytical ones, and each measures the portfolio against a different yardstick.

| | Portfolio Performance | Allocation Review |
|---|---|---|
| Place in workflow | Step 2 | Step 3 |
| Compared against | Benchmark return | Target allocation |
| Table rows | Portfolio return, benchmark return, alpha | Seven asset classes |
| Table columns | QTD, YTD, 1-Year, 3-Year, Since Inception | Target, Current, Drift, Action |

Portfolio Performance looks at returns over time. Claude reports portfolio return, benchmark return and alpha for quarter-to-date (QTD), year-to-date (YTD), 1-year, 3-year and since-inception periods, doing so for every account and for the household as a whole. An attribution follows the table. It states which asset classes or positions drove returns, lists the top 3 contributors and top 3 detractors, and notes any outsized effect from one position.

Allocation Review looks at how holdings are currently divided. Drift is the gap between current and target weights, and Claude shows it with an action for US Large Cap, US Mid/Small, International Developed, Emerging Markets, Fixed Income, Alternatives and Cash. The follow-up here is a flag. Any drift beyond the rebalancing threshold in the client's Investment Policy Statement (IPS) is flagged, and the skill gives 3-5% as the typical threshold. The client's own IPS supplies the figure that applies.